**The Slack Plugin for Claude Code: An Overview**

Anthropic's knowledge-work-plugins repository on GitHub holds a Slack plugin in the folder partner-built/slack. The plugin integrates Slack with Claude Code and supplies tools for three kinds of work inside Slack: searching, reading messages, and sending them.

Its features come in two forms, commands and skills. A command is an instruction that the user types, beginning with a slash, to request a particular task. The plugin defines five of them, all carrying the `/slack:` prefix:

- `/slack:summarize-channel`
- `/slack:find-discussions`
- `/slack:draft-announcement`
- `/slack:standup`
- `/slack:channel-digest`

Four of these commands are followed by an argument, such as a channel name, a list of channels, or a topic. The exception is `/slack:standup`, which is typed with nothing after it. It works from the user's own recent Slack activity and turns that activity into a standup update.

A skill, the second form, is a body of guidance on how to do a kind of task well. Two skills are included. The one called slack-messaging covers the composition of well-formatted Slack messages and relies on mrkdwn, a syntax for formatting Slack message text. The one called slack-search covers how to search Slack effectively, whether the goal is to locate messages, files, channels, or people.